**Replacing the default log line for streamed refusals, and watching retries**

By default, a TypeScript app using Claude's client-side refusal fallback middleware (beta) logs an error when a streamed refusal gets through to its code. To handle that case yourself and branch on whether `kind` is `request_failed`, `chain_exhausted` or `no_credit_token`, set `onError`. PHP offers a hook at a different moment, just ahead of every retry, with the refused message, the fallback entry and that entry's index as inputs. It is called `onFallback`, and it has no default.